An audiobook platform helps crime novelists revise chapters while a slow narration job runs. To cope with refusals, the developer named several standby models in each request, and requests started failing with a 400 error once narration became a background job.

Server-side fallback on the Claude Messages API works with async tools under limits. They apply to any request with the wait tool, a running result (`status: "running"`) or a late result. Every model listed in `fallbacks` must support async tools, or the request returns a 400 error.

Either prune the list or send:

```json
"fallbacks": "default"
```

The API then skips fallback models that lack support. If none is left for the refusal's category, the refusal stands. Falling back in the app's own code doesn't escape the rule, because that model must support async tools too.